**Prompt cache lifetime, Claude Java SDK: configurable? What values?**

Yes. The time to live (TTL) is set on `CacheControlEphemeral`, the object that marks content for prompt caching in the Claude API. Its builder has a `.ttl(...)` call, and the constants to pass are `CacheControlEphemeral.Ttl.TTL_1H` and `CacheControlEphemeral.Ttl.TTL_5M`.

```java
import com.anthropic.models.messages.TextBlockParam;
import com.anthropic.models.messages.CacheControlEphemeral;

TextBlockParam.builder()
    .text(longSystemPrompt)
    .cacheControl(CacheControlEphemeral.builder()
        .ttl(CacheControlEphemeral.Ttl.TTL_1H)  // or TTL_5M
        .build())
    .build()
```

Setting a TTL is optional, so `CacheControlEphemeral.builder().build()` with no `.ttl(...)` call is also valid. Note that the TTL belongs to the cache control object, which you then hand to the block's `.cacheControl(...)` method.